**Q: When the growth-pulse skill finishes, does the full report replace what I see in chat, and what format does it come in?**

The full report comes in addition to the chat version. The growth-pulse skill in Anthropic's Small Business plugin (repository anthropics/knowledge-work-plugins) produces a one-page "pulse" on whether a business's growth engine is working. It tells Claude to deliver the full pulse alongside the chat pulse, additive and never a replacement. The format follows the owner's stored choice: Claude checks the `Output preference` in the `## Business context` block, a shared style guide rule kept in `../../shared/artifact-style.md`. The skill also instructs Claude never to default to a markdown file.